**`CLAUDE_CODE_CHILD_SESSION=1` in Claude Code**

`CLAUDE_CODE_CHILD_SESSION=1` is an environment variable that Claude Code v2.1.172 and later sets in Bash tool, PowerShell tool and hook commands. It is present only in subprocesses that Claude Code itself starts. A CLI that writes the `<claude-code-hint />` tag, the stderr line that recommends its official-marketplace plugin, should use this variable as the gate when it can require v2.1.172 or later.